Running Claude Opus 5 without thinking is possible as long as the effort level stays at `high` or below. At the levels `xhigh` and `max`, the attempt to switch thinking off is rejected with a 400 error. PHP developers who hit that error can lower the effort or leave thinking on. The Anthropic PHP SDK argument subject to this limit is the following:

```php
thinking: ['type' => 'disabled'],
```